Before wiring a dance school's timetable assistant to the Claude API, its developer writes a small check on the token that Okta returns. She needs to know which values to expect.

In Workload Identity Federation, Anthropic accepts an Okta-signed JWT in exchange for a short-lived access token. For a service app using the `client_credentials` grant, three claims matter:

- `iss` is the issuer URL of the authorization server, such as `https://acme.okta.com/oauth2/aus1a2b3c4d5e6f7g8h9`.
- `sub` is the service app's Client ID, which Okta fills in.
- `aud` must be `https://api.anthropic.com`.

The `aud` claim is the one to set deliberately. Okta takes it from the audience configured on the custom authorization server, and Anthropic validates it against that fixed value. If her check shows anything else in `aud`, she corrects the server's audience setting.